**Switching models after a harmless prompt is turned down**

An ordinary coding question goes to `claude-sonnet-5-5` through the Claude API and comes back declined, with `stop_reason` set to `refusal`. Nothing in the prompt was harmful, so the goal is an answer, and the route to it is a retry on another model. Developers who want full control can build that retry in their own code. Those who would rather not write it have two ready-made options, named server-side fallback and client-side fallback.